# Questions and answers about setting up Claude web search

**How is web search turned on?**
That depends on the product. A Messages API request needs a tool named `web_search` in its `tools` array, and options like `max_uses`, domain lists and `user_location` are set on that tool. Claude Managed Agents includes web search in the agent toolset by default, but `max_uses`, `citations` and `cache_control` are not part of it there.

**Can Claude Mythos Preview search the web?**
Yes. For Claude Mythos Preview, the platforms that support web search are the Claude API, Microsoft Foundry, and Claude Models on Google Cloud (Google managed).

**Is the tool eligible for Zero Data Retention (ZDR)?**
It is, subject to restrictions for Covered Models. The exception concerns `web_search_20260209` and later versions. These use dynamic filtering, in which Claude runs code to filter search results before they reach the context window. For that reason they lack eligibility for Legacy ZDR, EFS ZDR and HIPAA readiness by default.

**How is dynamic filtering disabled on those versions?**
Add `"allowed_callers": ["direct"]` to the tool definition. Claude then calls web search directly instead of from code execution.

```json
{
  "type": "web_search_20260209",
  "name": "web_search",
  "allowed_callers": ["direct"]
}
```

**Is that setting ever mandatory?**
On `web_search_20260209` and later, it is required for models without support for programmatic tool calling. Omitting it with such a model produces a 400 error whose message says to set it.